Headings such as Revenue Projections, Discount Rate and Output Quality, each followed by bullets like "Projects revenue for at least 5 years forward," show how the quality of a DCF model can be spelled out for per-criterion scoring. Claude Managed Agents (beta) requires a markdown document of this kind for every outcome, the end result that a session's agent iterates toward. An outcome cannot be defined without one, and the document is called a rubric.